**How to retrieve a federation rule from the Claude API with curl**

A federation rule is an authorization rule that ties an external OIDC identity to Anthropic. These steps fetch one rule through the Get Federation Rule endpoint.

1. Obtain the right credential. The endpoint needs an OAuth access token with the `org:admin` scope. There are two ways to get one: run the command below, or use a workload identity federation rule. An Admin API key will not work.

```bash
ant auth login --scope org:admin
```

2. Find the rule's ID. Federation rule IDs begin with `fdrl_`, as in `fdrl_01SDCCSbTxrXDpWc1phhtcfK`. The ID is a string that fills the `federation_rule_id` path parameter.

3. Send the request.

```bash
FEDERATION_RULE_ID=fdrl_01SDCCSbTxrXDpWc1phhtcfK

curl https://api.anthropic.com/v1/organizations/federation_rules/$FEDERATION_RULE_ID \
    -H 'anthropic-version: 2026-10-21' \
    -H "Authorization: Bearer $ANTHROPIC_API_KEY"
```

The variable name `ANTHROPIC_API_KEY` can mislead here. Whatever the variable is called, the bearer value has to be the `org:admin` OAuth access token from step 1.

4. Adjust the headers if needed. Besides the `Authorization` header that carries the token, the endpoint accepts two optional headers. `anthropic-version` is a string, set to `2026-10-21` above. `anthropic-beta` is an array of `AnthropicBeta` values, and this request leaves it out.

5. Read the result. A 200 response holds a `BetaFederationRule` object. In the example response, `type` is `"federation_rule"` and `id` holds the rule's `fdrl_` ID.